"I want this job to have its own identity, not mine," says the developer of a bike-rental app. His overnight task has Claude sort customer damage notes, nobody watches it run, and he may change employers someday. He isn't an admin and doesn't know who sets up such an identity.

Claude Platform calls it a service account. A service account key acts as the service account and doesn't stop working when one person leaves, so it suits shared or unattended workloads that have to use a key.

An organization admin creates a new service account on the Service accounts page in the Claude Console (`platform.claude.com/keys/service-accounts`). The admin also adds it to the workspace. If the job is moving off a legacy workspace key, the developer asks an organization admin to create the service account key too. That key stops working when the service account is archived.